Setting up your own breakout in Anthropic's Agent SDK workshop (anthropics/agent-sdk-workshop) involves choosing tools, writing a prompt and supplying some JSON, and these go in two places inside the breakout's folder under `02-breakouts/`. The JSON goes into the folder called `data/`. The tool selection and the prompt belong in the Python file `config.py`, for example `02-breakouts/my-agent/config.py`.